Agent Skills are organized collections of files that package domain expertise, such as workflows, best practices, and scripts, in a format agents can access and apply. Anthropic created them after repeatedly meeting the same gap while building and deploying agents: the agents had intelligence and capabilities, but not always the expertise to tackle real work effectively. In Anthropic's words from its January 22, 2026 article on the subject, skills "turn a capable generalist into a knowledgeable specialist."